An OpenTelemetry destination on Claude Platform hands span data to the service you chose. From delivery onward, that service holds the data outside Anthropic, and its own retention and access controls govern it. SDK spans, which come from tracing in your client, take a different route than API spans: they travel straight from your environment to your exporter.